Reading her proxy's logs, Fatima, a network analyst at a shipping insurer, sees the Claude apps gateway asking for tunnels to raw IP addresses when it calls Anthropic, and sees nothing for her metrics collector.

Both observations match the default for a gateway with `HTTPS_PROXY` set. Three kinds of request are resolved and checked locally, then sent by `CONNECT` to the checked IP address through the proxy: `provider: anthropic` upstreams, Workload Identity Federation token exchange, and `telemetry.forward_to` exports. The exception is a telemetry collector listed in `NO_PROXY`, like hers, which is reached directly.

To see hostnames instead, Fatima can activate proxy-only egress (v2.1.277 or later, `CLAUDE_GATEWAY_PROXY_IS_EGRESS_BOUNDARY=1`), which hands these hostnames to the proxy. It needs `NO_PROXY` and `no_proxy` empty, and a proxy allowlist at least as strict as the gateway's own check.